**Why no fixed token discount applies to a smarter Claude tier**

A team comparing Claude model tiers on cost can expect the smarter tier to use fewer tokens per task, but it cannot assume a set amount. How much fewer varies with the model pair and the regime, and each measurement to date comes from a single draw. Such readings indicate which way token use moves, without fixing how far. The cost-plausibility screen of an eval-driven cost search weighs them under the name token-economy evidence.